**We isolate ZDR customers by workspace on Claude Platform. Will that design carry over to Amazon Bedrock?**

Not directly, because the unit that zero data retention (ZDR) attaches to changes with the platform. For end customers (your customers whose requests you send to Claude), ZDR applies to a workspace on Claude Platform, Claude Platform on AWS and Claude Models on Google Cloud (Anthropic managed). Your design fits those three.

On Amazon Bedrock, ZDR applies to a whole AWS account, so traffic that shouldn't have it belongs in another account without ZDR. Two more platforms have a similarly wide reach: ZDR can cover a whole Google Cloud project on Claude Models on Google Cloud (Google managed), and a whole subscription on Microsoft Foundry.